The federation rule object in the example 200 response of the Claude API's beta Archive Federation Rule endpoint identifies itself with these values:

```json
{
  "id": "fdrl_01SDCCSbTxrXDpWc1phhtcfK",
  "type": "federation_rule"
}
```

Its other fields include `name`, `description`, `attributes`, `issuer_id`, `issuer_name`, `oauth_scope`, `token_lifetime_seconds`, `applies_to_all_workspaces`, `workspace_id`, `workspace_ids`, `archived_at`, `archived_by_actor_id`, `created_at`, `created_by_actor_id`, `updated_at` and `updated_by_actor_id`. The object describes an authorization rule that binds an external OIDC identity to Anthropic.